`starting_at`, the required date parameter of the Claude Code Analytics API, is interpreted in UTC, as is every date in this API. Its value uses YYYY-MM-DD format and stands for UTC midnight on that day. A request with `starting_at=2025-09-08` returns metrics for that single day, and the records show the date like this:

```json
"date": "2025-09-08T00:00:00Z"
```